Every month Tomás, who handles finance operations at a design agency, is asked how much each client engagement cost in Claude usage. The teams keep one claude.ai Project per engagement, and he has been splitting the organization's total by hand in a spreadsheet.

The usage and cost reports can do this split, and version 2.20.0 (2026-12-10) of the Anthropic Python SDK added what his reporting script needs. That release added filtering and grouping by claude.ai Project to the usage and cost reports, which gives him figures per engagement. It also added support for Project tags in the Admin API, along with filtering and grouping by Project tag in the same reports. If several Projects belong to one client and share a tag, he can group by that tag. His script needs 2.20.0 or later for both options.